**Q: After a Claude Security fix run I went looking for `patches.json` and the scratch copies, and found nothing. Where did they go?**

They were deleted on purpose. As its final step, the Claude Security plugin's `patch_artifacts.py` script removes the whole patch working ground, the area at `<report dir>/.claude-security-run/patch-<ts>/` where the working record is written.

Removal starts with every scratch workspace (`scratch-F<n>`). Next goes the `patch-<ts>` directory itself, including `patches.json`, the prepared `findings/` and the raw diffs. The `.claude-security-run/` directory above it is removed too, but only when nothing else remains in it.

A fix run leaves only the `patches/` products behind.